Hand an instruction to a language model that has finished only its first training stage, and it is not inherently good at carrying it out. The same weakness applies to questions, and getting the wanted result often takes a highly skilled prompt engineer. What the model learned in that stage was to read the earlier part of a document and predict the word that comes after it. The stage is pretraining, and models pretrained this way, Claude's underlying model among them, are autoregressive language models.